**Install** is the button that adds a marketplace plugin to Cowork: select the plugin, then click it. The install does not add any connector or sign you in to one. Connectors are MCP servers that give Claude access to an external service, and when a plugin includes them there is a second step. Open the plugin's **Connectors** tab afterward and add or connect each one.